**Which key do I need to change a plugin's installation setting via the Claude Plugins API?**

You need an Admin API key that has the `write:plugins` scope. That is the credential accepted by Set Plugin Installation Setting, the Claude Enterprise endpoint that writes an organization-owned Plugin's installation setting for the organization or for an RBAC Group. The key is sent as a bearer token:

```bash
curl https://api.anthropic.com/v1/organizations/plugins/$PLUGIN_ID/installation_settings/$TARGET \
    -H 'Content-Type: application/json' \
    -H 'anthropic-version: 2026-10-21' \
    -H "Authorization: Bearer $ANTHROPIC_API_KEY" \
    -d '{"installation_preference": "required"}'
```

Here `$ANTHROPIC_API_KEY` holds the Admin API key with `write:plugins`.